**The `arguments` frontmatter list in Claude Code skills**

`arguments` is a frontmatter field in a Claude Code skill's `SKILL.md` that declares named arguments. Each name maps to a position in the order listed, and the skill body uses it as a `$name` placeholder.

```yaml
arguments: [issue, branch]
```

With this declaration, `$issue` expands to the first argument passed when the skill is invoked, and `$branch` expands to the second. A declared name that has no matching argument expands to an empty string.